No secret key needs to be generated or stored when you adopt Claude Models on Google Cloud (Anthropic managed), because identity comes from Google. The Anthropic organization created during setup can't have API keys issued for it in the Claude Console. What proves who is calling is a Google OAuth 2.0 access token with the `https://www.googleapis.com/auth/cloud-platform` scope, sent on every request as the value of an `Authorization: Bearer` header.